The value in **Prompt verdict timeout (ms)** applies to more than members' prompts in Inference hooks, the Claude Enterprise feature that asks your AI security server for allow or deny verdicts. **Test connection** uses it, and so do the recovery checks that run after the circuit breaker trips. For that reason, the field accepts changes even when **Check prompts and tool calls** is switched off. It doesn't govern file checks (beta), which have a separate timeout of their own.